**Claude Code refuses the service a contractor normally uses**

Oluwaseun, a contractor, set up Claude Code on a client's laptop to reach models through the same provider he uses for other jobs. Claude Code refuses, and the message opens with a line like this:

```text
Your organization's managed settings allow Claude Code to use: Anthropic API, Amazon Bedrock.
```

The client's managed settings, its deployed policy, include an `allowedProviders` list of permitted API providers. Claude Code refuses when the session's provider isn't on the list. It also refuses when the session uses an endpoint that isn't pinned the way the list's entry requires.

The refusal can come at three points: at startup, before a login, or when the session next contacts the API. The opening line names the permitted providers, and Oluwaseun follows the message's `To continue:` steps to get working again.